**`actor_iss`, `creator_issuer`, and `principal.issuer`**

`actor_iss`, `from: creator_issuer`, and `principal.issuer` are places where your other services may match an identity provider's URL from self-hosted Claude Managed Agents. The first is a claim of agent tokens, the second fills a header, and the third appears in callback requests for short-lived tokens. When the issuer moves from HTTP to HTTPS for an upgrade from 0.17.0 or earlier, add the HTTPS URL to every rule on them. Do the same for the rules and grants of your own authorization service. Any deny rule you overlook stops applying silently.